When a user knows the name of a company, a location or a metric and wants to look it up, a name-based search serves that need, within the limits of the data that is available. This lookup is the second of the four core functions that the Claude marketplace listing gives for the Carbon Arc MCP Server.